**Questions and answers: why Postman chose Claude**

Postman, the API platform, needed a model for Agent Mode, its AI assistant for automating API workflows. These answers follow Anthropic's case study of the decision.

**How did Postman compare models?**
It evaluated multiple model providers and measured the quality of their output on development and coding tasks.

**Which model won?**
Claude Opus 4.6 became the default model choice in Agent Mode, because the evaluation showed it was the best-performing model for those tasks. Postman found that Claude consistently delivered the best results, particularly for code generation.

**Did anything besides code quality stand out?**
In the evaluation that led to Opus 4.6, the team noted Claude's single-shot performance. Developers preferred a model that delivered complete, usable outputs to one that repeatedly asked for confirmation.

**Was performance the only criterion?**
No. The decision also came down to trust and fit, since Anthropic's approach to information usage and organizational governance aligned with what Postman's customers expect. CEO Abhinav Asthana said, "The fact that Claude is available through Amazon Bedrock and that Anthropic has a mature enterprise governance story matters a lot when we're talking to Fortune 500 teams."

**How hard was the integration?**
Working through Amazon Bedrock, Postman went from model evaluation to a production-ready integration in hours, and no infrastructure rebuild was required. "We were already using Opus 4.6, and Sonnet shares much of the same capability profile, so adding it didn't require rebuilding anything," Asthana said.